On Claude Code v2.1.269 or later, a non-interactive `claude -p` run can list output styles or switch between them. One command handles both jobs, depending on whether a style name follows it:

```text
/output-style            lists the output styles
/output-style <style>    switches to the named style
```

Omit the argument to see the choices, or replace `<style>` with a name to change styles through `/output-style`.